# Decision guide: which request deletes a vault credential on your platform?

The Claude API's beta Delete a Credential endpoint removes a credential from a vault. The host, the authentication and the placement of the workspace ID differ by platform.

**Calling the Claude API directly with an API key?** Send the key as a bearer token to `api.anthropic.com`.

```bash
curl https://api.anthropic.com/v1/vaults/$VAULT_ID/credentials/$CREDENTIAL_ID \
    -X DELETE \
    -H 'anthropic-version: 2026-10-21' \
    -H 'anthropic-beta: managed-agents-2026-04-01' \
    -H "Authorization: Bearer $ANTHROPIC_API_KEY"
```

**Working on Claude Platform on AWS?** Sign the request with SigV4, the AWS signing scheme that curl applies through `--aws-sigv4`, and name the workspace in the `anthropic-workspace-id` header.

```bash
curl https://aws-external-anthropic.$AWS_REGION.api.aws/v1/vaults/$VAULT_ID/credentials/$CREDENTIAL_ID \
    -X DELETE \
    -H 'anthropic-version: 2026-10-21' \
    -H 'anthropic-beta: managed-agents-2026-04-01' \
    --aws-sigv4 "aws:amz:$AWS_REGION:aws-external-anthropic" \
    --user "$AWS_ACCESS_KEY_ID:$AWS_SECRET_ACCESS_KEY" \
    -H "x-amz-security-token: $AWS_SESSION_TOKEN" \
    -H "anthropic-workspace-id: $ANTHROPIC_AWS_WORKSPACE_ID"
```

**Working on Google Cloud (Anthropic managed)?** Use a gcloud access token as the bearer token. Here the project and the workspace ID belong to the URL path, ahead of `/invoke/v1/vaults/...`.

```bash
curl https://claude.googleapis.com/v1/projects/$ANTHROPIC_GOOGLE_CLOUD_PROJECT/locations/global/workspaces/$ANTHROPIC_GOOGLE_CLOUD_WORKSPACE_ID/invoke/v1/vaults/$VAULT_ID/credentials/$CREDENTIAL_ID \
    -X DELETE \
    -H 'anthropic-version: 2026-10-21' \
    -H 'anthropic-beta: managed-agents-2026-04-01' \
    -H "Authorization: Bearer $(gcloud auth application-default print-access-token)"
```

| Platform | Authentication | Where the workspace appears |
|---|---|---|
| Claude API | API key as bearer token | Not named in this request |
| Claude Platform on AWS | SigV4 with AWS keys and session token | Header |
| Google Cloud (Anthropic managed) | gcloud access token as bearer token | URL path |

All three URLs end in the same segment, `/v1/vaults/$VAULT_ID/credentials/$CREDENTIAL_ID`, and all three commands use `-X DELETE`.